Structural facts are the part of a Claude API latency profile that no log shows. They concern how the application is built: how requests are assembled and how a task moves from one model call to the next. The code is the only place to find them, specifically the request-building code and the agent loop. Reading it is unbilled. A profile drawn from logs alone is therefore incomplete, however detailed its timestamps are.